A team running a hotel booking assistant has wrapped every call to Claude in hand-written timing code. The wrappers drift out of date whenever someone adds a new call, and the team wants one place to see what ran.

OpenTelemetry export on the Claude API replaces that workaround. The API can emit a span, meaning one record of work within a trace, for each model request and for each tool use that the API runs. This covers Messages API requests and Managed Agents sessions. The spans appear in the team's own observability platform with no change to the application code.

To start receiving them, someone with the admin role in the team's Claude Console organization adds a destination, which gives the API the platform's OTLP (OpenTelemetry protocol) endpoint and the way to authenticate with it.